**Discovering TestDino manual runs, then inspecting one**

Locating a manual test run in TestDino and examining it are separate jobs with separate tools. To search across runs, five criteria are available: name, state, release, environment and tags. A request such as "list manual runs for a release" is this kind of search, and the tool for it is `list_manual_runs`. To view the metadata and rollup stats belonging to one particular run, the TestDino plugin's `testdino-manual-runs` skill points to `get_manual_run` instead.